A template generates IAM policies for a tailoring service's fit-advice assistant by gathering everything that belongs to `aws-external-anthropic`. The developer assumes the output is complete for connecting the team's bucket and key. Two permissions from a different AWS service are missing from it.

Setting up Enterprise Frontier Safeguards, in beta on Claude Platform on AWS, also requires the signed-in IAM principal to hold a pair of AWS STS actions:

- `sts:GetWebIdentityToken`
- `sts:TagGetWebIdentityToken`

A policy that the team writes for itself has to grant both, in addition to the storage, organization, console, workspace and key actions. Granting one of the two leaves the policy short. The developer adds the pair to the template. A teammate whose principal uses the `AnthropicFullAccess` policy has nothing to add, since that policy includes both STS actions.